An engineering director enforces company rules for Claude Code by having each project's Dockerfile copy a policy file into its dev container. During a review she sees that a contributor deleted these lines in a routine cleanup:

```dockerfile
RUN mkdir -p /etc/claude-code
COPY managed-settings.json /etc/claude-code/managed-settings.json
```

On Linux, Claude Code reads `/etc/claude-code/managed-settings.json` and applies it at the highest precedence in the settings hierarchy. The weakness of her approach is the file's delivery: the Dockerfile lives in the repository, so anyone with write access can change or remove the step.

Server-managed settings fit her need. They deliver Claude Code managed policy from the claude.ai admin console, which keeps the policy outside the repository. She should deliver the policy from that console instead of relying on a copy step in each project's Dockerfile.